**An agent definition with no effort level**

Agents on a self-hosted Claude Managed Agents server may leave effort unspecified, and the session then falls back to a level defined for the model. That fallback has to appear among the levels the model accepts: if it accepts only `low` and `high`, the fallback can't be `medium`, `xhigh` or `max`. In `models.settings`, the accepted list is `effort_levels` and the fallback is `effort_default`. Declaring `effort_supported: true` makes each one mandatory wherever the model lacks a built-in value for it.